# Category Placeholders in the Customer Support Plugin

The Customer Support plugin in Anthropic's knowledge-work-plugins GitHub repository provides ticket triage, escalation management, response drafting, customer research and knowledge base authoring for support teams. It is designed primarily for Cowork, Anthropic's agentic desktop application, and also works in Claude Code. Its files refer to outside tools in a particular way, which the plugin's CONNECTORS.md explains.

## The placeholder pattern

Where a plugin file needs to mention a tool, it writes `~~category`, two tildes followed by the name of a kind of tool. The placeholder stands for whatever tool the user connects in that category. `~~support platform`, for example, might mean Intercom, Zendesk or any other support tool with an MCP server.

## Why the files name categories

CONNECTORS.md describes plugins as **tool-agnostic**. A workflow is written in terms of categories, such as support platform, CRM and chat, rather than in terms of specific products. The plugin's `.mcp.json` file pre-configures specific MCP servers, but those servers are not the only ones that fit: any MCP server in the same category works.

## The seven categories

The Customer Support plugin has seven connector categories, and each has a placeholder of its own:

| Category | Placeholder |
|---|---|
| Chat | `~~chat` |
| Email | `~~email` |
| Cloud storage | `~~cloud storage` |
| Support platform | `~~support platform` |
| CRM | `~~CRM` |
| Knowledge base | `~~knowledge base` |
| Project tracker | `~~project tracker` |

Four of the placeholders contain a space, and `~~CRM` is the only one written in capitals.